A development manager in Valencia is weighing two uses for a plot of land: housing for older residents or a flex living building. Her study needs property values, similar properties for comparison, population figures and some measure of demand. She wants to know whether one tool in Claude can guide work across all of those topics.

The Fragua Data Spain plugin in the Claude marketplace includes a skill for this, named `fragua-data-spain-governance`. The skill guides Spanish real-estate analyses that use Fragua Data Spain. The areas it covers include valuations, comparables, cadastre, market metrics, demographics, demand, land developments, senior living, flex living and PBSA.

Her two options match senior living and flex living on that list. Her supporting questions match valuations, comparables, demographics, demand and land developments. The skill comes with the plugin, which she adds through "Add to Claude" on its listing.